A very long webpage can consume many tokens once Claude's web fetch tool loads it into context. Developers who want a ceiling on that can give the tool a content length in tokens, and text past that length is cut off. The setting is `max_content_tokens`, as in `{"type": "web_fetch_20250910", "name": "web_fetch", "max_content_tokens": 100000}` for a Messages API request. With Claude Managed Agents, the same field belongs on the agent toolset's `web_fetch` entry.